**Q: One of our developers also has a login at another company that manages Claude Code through the Enterprise Admin Console. If she signs in to that organization in her terminal, whose settings win?**

On a computer with no managed settings, the other organization's settings do. When a developer signs in to Claude Code with another organization that's set up the same way, that organization's Enterprise Admin Console settings apply instead of yours. This includes its OpenTelemetry collector, so your collector configuration is replaced along with everything else. She doesn't need administrator access to make the switch. To limit it, set either `forceLoginOrgUUID` or `allowedAdminConsoleOrgUUIDs` in the computer's managed settings. Keep in mind that the `forceLoginOrgUUID` check runs on the developer's computer and isn't a security boundary.